# Comparison: organization-owned and member-owned Plugins

A Plugin object in the Claude Plugins API has one of two kinds of owner, and several fields behave differently for each. The API is limited to Claude Enterprise organizations without HIPAA readiness enabled. Its Create Plugin endpoint, `POST /v1/organizations/plugins`, makes organization-owned Plugins.

| | Organization-owned | Member-owned |
|---|---|---|
| `owner` | `type: "organization"` | `type: "user"` with `user_id` |
| Where it lives | A marketplace the organization owns | The member's personal plugin marketplace |
| `name` | Fixed for its lifetime | Changes when the owner renames it in claude.ai |
| `organization_installation_preference` | Has a value | Null |
| `organization_installation_preference_inherited` | True or false | Null |

Because a member-owned Plugin keeps its `id` through a rename, code that tracks Plugins of both kinds should key on `id`.

For an organization-owned Plugin, `organization_installation_preference` is one of `required`, `auto_install`, `available`, or `not_available`; a value the API does not yet name is returned as stored. Every member gets this organization-wide setting, except where an RBAC Group the member belongs to holds its own. The value is either the Plugin's own setting or its marketplace's default, and the `_inherited` field is true in the second case. Member-owned Plugins have shares instead of these settings.

Who created a Plugin is recorded separately from who owns it. `created_by` may be a user actor, or an `api_actor` whose `api_key_id` identifies an Admin API key in the same form as the Compliance API activity feed. It is null if no creator was recorded.